**`allowedProviders: ["gateway"]`**

`"allowedProviders": ["gateway"]` is an entry for Claude Code's `managed-settings.json` that refuses any Claude Code session not running on the Claude apps gateway named by `forceLoginGatewayUrl`. It goes beside the login keys and requires Claude Code v2.1.285 or later.

```json
{
  "forceLoginMethod": "gateway",
  "forceLoginGatewayUrl": "https://claude-gateway.internal.example.com",
  "parentSettingsBehavior": "merge",
  "allowedProviders": ["gateway"]
}
```

The key must stay off the machine that hosts the gateway itself, because `claude gateway` refuses to run there when `allowedProviders` is present. Claude Desktop's Cowork and Code tab sessions have to match the list as well.